Claude Haiku 4.5 appears among the supported models of the beta advisor tool on both the Claude API and Claude Platform on AWS. That support doesn't let it advise itself. When Claude Haiku 4.5 is the executor, the model performing the task, Claude Haiku 4.5 is not an accepted advisor, the model consulted for guidance. Within the Haiku family its one option is Claude Haiku 5.5, model ID `claude-haiku-5-5`.